# Reading a log of one successful link

The log below is illustrative. It comes from a Python back end that implements Linked billing, a beta feature of Claude Platform OAuth in which a customer approves your app so that their Claude organization can pay for Claude API requests.

```text
14:02:10 callback received
14:02:10 state ok, iss ok
14:02:10 no error parameter
14:02:10 exchange sent
14:02:20 exchange timed out
14:02:21 exchange resent, success
14:02:21 response stored
```

**Lines 1 to 3.** `auth.claude.com` has redirected the browser to the app's redirect URI. The handler compares `state` with its stored copy, which establishes that the same browser returned, and compares `iss` with `https://identity.anthropic.com/users`, which establishes that Claude issued the callback. Had either been absent or different, the log would end here. An `error` parameter in place of a code would have meant that no connection was created.

**Line 4.** The exchange goes out immediately, since the code dies after 5 minutes. It is a JSON POST to `https://auth.claude.com/v1/oauth/token` carrying `grant_type` set to `"authorization_code"`, `code`, the PKCE `code_verifier`, the `redirect_uri` from the pushed authorization request, `client_id`, `client_assertion`, and `client_assertion_type` set to `"urn:ietf:params:oauth:client-assertion-type:jwt-bearer"`.

**Lines 5 and 6.** The `httpx2` call ran past its `timeout=10`. The remedy for a timeout is to send that same code once more. An `unauthorized_client` reply would have called for a look at the app instead, which usually lacks an operator service account or default workspace, or has an archived workspace.

**Line 7.** The tokens arrive only once. The `access_token` is the customer's own, not your service account's, and bills only this customer for up to 1 hour. A `refresh_token` is present only if the app asked for `offline_access`. Both are saved as secrets.